**Restarting Claude Code background sessions**

After the Claude Code binary has been updated, running background sessions can be restarted so that they pick up the new binary, and `claude respawn --all` performs that restart. Note that `--all` applies to running sessions. To restart one particular background session, including one that has stopped, pass its ID instead, as in `claude respawn 7c5dcf5d`; this single-session form handles running sessions as well.